A data analyst at a logistics firm wants to know when each employee last used Claude. He requests one day from the Claude API's List User Activity endpoint (`GET /v1/organizations/analytics/users`), and the last-active value simply repeats the day he asked for.

That is expected. In single-day mode, `last_activity_date` equals the requested `date`. For a more informative value he should use date-range rollup mode, where the field is the latest active day from `starting_date` (inclusive) to `ending_date` (exclusive):

```bash
curl "https://api.anthropic.com/v1/organizations/analytics/users?starting_date=2026-03-01&ending_date=2026-04-01" \
    -H 'anthropic-version: 2026-10-21' \
    -H "Authorization: Bearer $ANTHROPIC_API_KEY"
```

This window runs from March 1 through March 31, and the value is never a day earlier than the window start. The endpoint is available on a Claude Enterprise plan with a `read:analytics` API key, and the field is omitted while last-activity reporting is not enabled for the organization.